**Next on my list is organization webhooks on Claude Platform. I already know the admin login for `ant`, so do I just run that again?**

No, organization webhooks have their own sign-in procedure. The command you know is the standard interactive route in the `ant` CLI to an access token with the `org:admin` scope for the Claude Admin API:

```bash
ant auth login --profile admin --admin
```

That token is what you use for work such as inviting members or managing service accounts, federation issuers and federation rules. For organization webhooks you sign in another way, so look up the instructions titled "Sign in for organization webhooks" and follow those steps in place of this command.